Priya leads a mobile team and noticed that Claude had begun reviewing code in a repository she never set up for it. She wants to know which repositories were brought in and when.

The Compliance API activity feed answers this. Whenever a repository is added to the org-level Claude Code Review configuration, the feed records a `claude_code_review_repository_added` activity, and the `activity_types[]` filter returns only those entries:

```
GET /v1/compliance/activities?activity_types[]=claude_code_review_repository_added
```

Each entry names the repository through `repo_name` and `repo_owner`, which is the GitHub org or user that owns it. `config_id` is the ID of the repository configuration, and `trigger_mode` says when code review is triggered. The `actor` field and the optional `created_at` field cover who and when. A page can hold fewer than `limit` activities while `has_more` is `true`, so Priya keeps paging until `has_more` is `false`.